The vendor-check skill in Anthropic's Legal Productivity Plugin, which reports on the status of agreements with a vendor, carries a notice about its limits. The notice reads: "This command assists with legal workflows but does not provide legal advice." It adds that agreement status reports should be verified against original documents by qualified legal professionals.